**Supplying the WIN32 auth callback to clear C2259**

Clearing error C2259 on a Zoom auth listener can come down to one Windows-only method that the compiler flags as abstract. The partner-built Zoom plugin's Meeting SDK guide, in `anthropics/knowledge-work-plugins`, adds it in two places, each guarded by `#if defined(WIN32)`: a definition in the .cpp file, which may be empty when the app has no use for it, and an `override` declaration in the header. The method is `onNotificationServiceStatus` from `IAuthServiceEvent`.

```cpp
#if defined(WIN32)
void onNotificationServiceStatus(SDKNotificationServiceStatus status, SDKNotificationServiceError error) override;
#endif
```